A `next_page` value of `null` marks the end of a user profile list on Claude Platform. Until a response carries that value, request another page. The number of profiles in a response tells you nothing about whether you've finished, since a page might contain fewer user profiles than `limit`, or none at all, while the list still continues.